Image uploads to Claude give the best results at 1000x1000 pixels or larger. Small or low-resolution images should be avoided where possible. The 1000x1000 figure is a recommendation for quality and is separate from the upper limit on image dimensions in a chat, which is 8000x8000 pixels.